A computational biologist at a small biotech is comparing results with a collaborator who used a different alignment method and a different genome build. He needs to know what he can switch and what happens if he sets nothing.

Two parameters of nf-core/rnaseq 3.22.2 cover this, as listed in the reference page of the nextflow-development skill in Anthropic's Bio-Research plugin. The `--aligner` parameter defaults to `star_salmon`, and its other options are `star_rsem` and `hisat2`. The `--genome` parameter has no default, so leaving it out does not pick a genome for him. The reference lists `GRCh38`, `GRCh37`, `mm10` and `BDGP6` as values.

To match a collaborator who used `star_rsem` on `GRCh37`, he would run:

```bash
nextflow run nf-core/rnaseq -r 3.22.2 -profile docker \
    --input samplesheet.csv --outdir results --genome GRCh37 \
    --aligner star_rsem
```